The Zendesk MCP Bridge is a plugin listed in the Claude marketplace. It brings live Zendesk Support workflows into Claude, and its marketplace listing summarizes the scope in one line: "Triage, investigate, update and report on Zendesk tickets." The plugin runs on the user's existing Zendesk account and permissions, and using it requires enrollment in the Zendesk Bridge Open EAP.